While writing setup notes for a parking-garage help bot, an engineer wants a screenshot of Google's permission prompt. He opens Claude's web console several times and the prompt never appears, so he wonders whether he skipped a step that the bot's code depends on.

His company signs in to Google Cloud with Workforce Identity Federation. In Claude Models on Google Cloud (Anthropic managed), people who sign in that way don't get Google's consent screen when they click **Open Claude Console**, so its absence is expected. Others might be shown the screen and asked to allow the Claude Console.

The bot is unaffected in both cases. The consent screen applies only to the Claude Console and not to API and SDK calls from your own code. For those calls, the calling identity needs an IAM role on the project, such as `roles/claude.user`.